**Q: I often clear a half-written prompt with `Ctrl+C` to fire off a quick command in Claude Code. Can I get the draft back afterwards, screenshots and all? How long is it kept?**

You can, provided you're on Claude Code v2.1.292 or later. Once your message or command has been sent, press `Up` to step back to the draft you cleared.

Claude Code holds on to the ten most recently cleared drafts for the current session, and each one keeps its pasted text and images, so a screenshot you pasted returns along with your words.

The limit on lifetime is the session itself: exiting Claude Code discards these drafts. Retrieve anything you still want before you quit.